`web_fetch` and `web_search` are the two web tools in the agent toolset of Claude Managed Agents (beta), and each has an `enabled` setting. That setting should be true only when the job, as it has been described, needs the web. An agent built for a general-purpose or open-ended job keeps both tools off, and the user is told how to switch them on. In the Java SDK, the value is set with `.enabled(...)` on `BetaManagedAgentsWebFetchToolConfigParams.builder()` or `BetaManagedAgentsWebSearchToolConfigParams.builder()`.